The coverage gap check is the handoff between the two reading paths in Contract Reasoning, the contracts skill of Anthropic's experimental Claude for Healthcare plugin. The first path is `sweep.mjs`, which runs toolless `claude -p` extractions over the corpus. Any documents that this script can't finish fall, via the coverage gap check, to reader agents, the subagents that carry out the rescue pass.